"It's one string, I'll change it on the live server," says the developer of a parking garage's billing chatbot, about to swap the model ID for `claude-opus-5-6` during lunch.

The swap can fail. If only the model ID changes, Messages API requests that work on the current model can return a 400 error on Claude Opus 5.6. Code from Claude Opus 4.5, for example, may send thinking budgets, sampling parameters or prefill, and Claude Opus 5.6 rejects all three.

Production traffic should move to Claude Opus 5.6 only after the migrated application has been tested in a development environment, whatever the starting model. Claude can help with the code changes:

```text
/claude-api migrate this project to claude-opus-5-6
```

The developer runs the migrated chatbot on a test copy, fixes the errors that show up, and then switches real customers over.